"Run the modernization" is Step 6, the last step in Anthropic's guide "How to prepare for AI-driven code modernization projects." It begins with an end-to-end run on a small part of the codebase, which includes reviewing the changes and landing them through the promotion policy, the agreed path by which certified changes reach production. The team fixes whatever doesn't work while fixing is still cheap, repeats the process until confident, and then scales to the full codebase.